**Q: My understanding is that whenever I reach Claude Managed Agents through a cloud provider, that provider runs the service. So AWS runs it on Claude Platform on AWS, and Google runs it on Google Cloud?**

That holds only for Amazon Bedrock. The operator of Claude Managed Agents (beta) depends on the specific platform:

| Platform | Who operates the service |
| --- | --- |
| Amazon Bedrock | AWS |
| Claude Platform on AWS | Anthropic |
| Claude Models on Google Cloud (Anthropic managed) | Anthropic |

So Anthropic runs the service on both of the platforms you named. Each of those two has its own guide describing what differs there, while Amazon Bedrock setup follows AWS's documentation.